# Code Review: A Cleanup Script That Stops Too Early

A pull request adds this script to decommission a Helm-deployed MCP tunnel on Claude Platform, where the feature is in research preview:

```bash
helm uninstall mcp-tunnel -n mcp-tunnel
kubectl -n mcp-tunnel delete secret mcp-tunnel
```

**Comment 1: a step is missing between these lines.** Decommissioning has three steps: stop the tunnel stack, archive the tunnel, remove the stored credentials. The script attempts the first and third and skips the second. Archiving is the action that invalidates the tunnel token and detaches the domain. Add an instruction to archive from the **MCP tunnels** list in the Claude Console after the uninstall. Archiving is also available over the API.

**Comment 2: the second line assumes one setup path.** A single Secret named after the release exists when the setup component ran with programmatic access. A deployment made without programmatic access has two Secrets that the operator created, `mcp-tunnel-token` and `mcp-tunnel-cert`, and the script never touches them. Name all three and pass `--ignore-not-found`, so the same line serves both paths.

**Suggested revision:**

```bash
# Step 1: stop the tunnel stack
helm uninstall mcp-tunnel -n mcp-tunnel

# Step 2: archive the tunnel in the Claude Console (MCP tunnels list)

# Step 3: remove stored credentials
kubectl -n mcp-tunnel delete secret \
  mcp-tunnel mcp-tunnel-token mcp-tunnel-cert \
  --ignore-not-found
```

**Comment 3: state the scope.** Note in the pull request description that this is the Claude Platform procedure, since removing a tunnel in Claude Enterprise has steps of its own.